Viktor is prototyping a TypeScript tool for his publishing team. Colleagues have already written procedure folders for handling documents, and he wants one call that makes them all usable and prints whatever comes back.

Those folders are Agent Skills, each holding a `SKILL.md` file, and the TypeScript Claude Agent SDK can enable them in a single `query` call. Setting `skills: "all"` lets Claude invoke every discovered skill, `settingSources` loads them from the filesystem, and `allowedTools` pre-approves tools that skills commonly need:

```typescript
import { query } from "@anthropic-ai/claude-agent-sdk";

for await (const message of query({
  prompt: "Help me process this PDF document",
  options: {
    cwd: process.cwd(),
    settingSources: ["user", "project"],
    skills: "all",
    allowedTools: ["Read", "Write", "Bash"]
  }
})) {
  console.log(message);
}
```

Since `cwd` is `process.cwd()`, Viktor has to launch it from a project with a `.claude/skills/` directory in the current directory or a parent up to the repository root.